**New to this. I have an AWS access key, a secret key and a session token. How do I hand them to curl when fetching compliance review notices on Claude Platform on AWS?**

Two of the three values go into one curl option, and the third goes into a header. For List Review Notices, the beta endpoint at `GET /v1/compliance/review/notices` that returns Anthropic's compliance review notices, the documented AWS request passes the access key ID and the secret access key to `--user`, joined by a colon. The session token travels separately, in the `x-amz-security-token` header:

```bash
--aws-sigv4 "aws:amz:$AWS_REGION:aws-external-anthropic" \
--user "$AWS_ACCESS_KEY_ID:$AWS_SECRET_ACCESS_KEY" \
-H "x-amz-security-token: $AWS_SESSION_TOKEN"
```

Those lines are a fragment of the full command. The first line is the option that makes curl sign the request with AWS SigV4. Set `AWS_ACCESS_KEY_ID`, `AWS_SECRET_ACCESS_KEY`, `AWS_SESSION_TOKEN` and `AWS_REGION` in your shell before running it.